**Lab handout: debugging a beta Claude request in your laptop's browser**

In this lab you send one request from a local page with the Anthropic TypeScript SDK. The setup is meant for development and debugging on your own computer.

**Step 1: create a limited key.** Make a Developer API key scoped to a single workspace that contains no production data. Give it a short expiration at creation time.

**Step 2: opt in to the browser.** The SDK disables browser support by default to avoid exposing credentials, so the client needs `dangerouslyAllowBrowser` set to `true`.

**Step 3: enable context editing.** This is a beta feature, meaning that it is offered ahead of general release for testing and feedback. Use the client's `beta` property, which covers most beta API features, and put the feature's beta header in `betas`.

```typescript
const client = new Anthropic({
  apiKey: labKey, // the key from step 1
  dangerouslyAllowBrowser: true
});
const response = await client.beta.messages.create({
  model: "claude-opus-5-6",
  max_tokens: 1024,
  messages: [{ role: "user", content: "Hello, Claude" }],
  betas: ["context-management-2025-06-27"]
});
```

**If the response is a 401 error.** Check your organization and workspace settings. Some of them, including zero data retention (ZDR), block browser requests regardless of the client option. Run the request from back-end code in that case.

**Step 4: keep the page local.** Do not host it for classmates or colleagues. Whoever can open a webpage can lift a credential from its code and do whatever that credential allows, and internal tools get no exemption. A shared version must call the Claude API from your own back end.